The offering named "ZDR for Claude Code on Claude Enterprise" provides zero data retention (ZDR) for Claude Code when it is used through Claude Enterprise. It stands apart from the Legacy ZDR arrangement for the Claude API, which is the one covering Claude Code on a Commercial organization's pay-as-you-go API keys. Coverage is conditional: a Claude Enterprise organization's Claude Code use is included only once Anthropic has enabled the offering for that organization.